**`egress` and `gke` values during a sandbox chart reinstall**

The `egress` and `gke` values in the sandbox values file stay as they are when you reinstall the self-hosted Claude Managed Agents sandbox chart, since a reinstall doesn't remove old policies. The one exception is `gke.sandboxAPIVersion`, which you delete if you set it. Confirm too that any `image.tag` or `image.references` matches your server's release. The reinstall erases Helm's history and keeps sandboxes, volumes, and network policies. Until it completes, no session is given a sandbox.